Claude for Teachers is Anthropic's offering for verified US K-12 educators, and it is free through July 30, 2028. An educator can reach it in two ways: by signing up as an individual teacher, or through an organization that their school or district sets up for everyone. The free period and its end date are the same on both routes.